**Temporary rollback for a withheld plugin: does it undo itself?**

*A content scan is withholding our team's plugin. I'd like to serve last week's version through Claude's Plugins API until the fix lands, then have things go back to normal.*

The rollback is possible, but it doesn't reverse on its own. For an organization-owned plugin in a `manual` marketplace, set `served_version_id` to an earlier version whose scan does not withhold the plugin. That version becomes the served version, and members get the plugin back.

Doing this pins the plugin permanently, which means your fixed version is served only when someone chooses it. Wait until the fixed version's scan reads `pass` or `warn`, then set `served_version_id` to that version yourself.